The `claude remote-control` command in Claude Code accepts neither `--sandbox` nor `--no-sandbox`. Passing the first flag produces `--sandbox is not supported by claude remote-control`, and passing the second produces `--no-sandbox is not supported by claude remote-control`. Each message names the flag that was given, and swapping one flag for the other only leads to the other error.